Strict tools or an output schema add a failure case to a message thread loop that you write yourself. When Claude's output never matches the schema, the response has `stop_reason: "schema_enforcement_failed"`, or a stream delivers an `error` event. Handle it immediately: leave that response out of the history your code maintains, and send the remaining conversation in a new create request (`"thread": {"type": "create"}`). Don't continue and wait for a 404 to trigger recovery. Message threads are a Messages API beta with header `message-threads-2026-08-12`.